**With most signing setups I've run, old keys get retired and old signatures become a headache. Same story for Access Transparency checkpoints?**

Not for a planned rotation. The Access Transparency transparency log (beta) lists the public keys that sign its checkpoints on the verifier keys endpoint, and a planned key rotation changes that list in two predictable ways. The new key is added before it starts signing, so it is already listed by the time you meet a checkpoint signed with it. Earlier keys stay listed afterward. As a result, the checkpoints you already hold, meaning the signed statements of log size and root hash you saved, keep verifying after the rotation.